**Finding the coding team's output in a chart of file types**

Rui built a bar chart of the kinds of artifacts his software company creates with Claude. He looked for a bar labelled for the developers' Claude Code work, found none, and noticed a tall HTML bar instead.

In responses from the Claude API's Get Artifact Activity endpoint, `GET /v1/organizations/analytics/artifacts`, the `artifact_type` field is a canonical artifact MIME type such as `text/markdown`, `application/vnd.ant.react` or `image/svg+xml`, or the value `other`. Claude Code and Cowork artifacts report as `text/html`, so the developers' artifacts are in that bar. His chart labels should cover `other` too. To tell the surfaces apart within `text/html`, Rui can group by product:

```bash
curl -G https://api.anthropic.com/v1/organizations/analytics/artifacts \
    -H 'anthropic-version: 2026-10-21' \
    -H "Authorization: Bearer $ANTHROPIC_API_KEY" \
    -d 'date=2026-09-01' \
    -d 'filter[]=artifact_type:text/html' \
    -d 'group_by[]=product'
```